**Who decides which edits to conversation history are valid on the Claude API?**

*Our agent's history keeps growing, so I plan to delete old material in my own code before each request. I figured the published pruning examples define what's allowed.*

They don't. Anthropic's Preserved thinking page governs which history edits are valid on the Claude API. The client-side prune recipes in the cost guide and in the cookbook, which trim history in your own code, do not account for it. Following one of those recipes faithfully therefore doesn't establish that your edit is valid. Read the Preserved thinking page first and check each planned edit against it. Where a recipe and that page disagree, follow the page.